**Q: I'm splitting a job across several Claude calls, with one call planning and the others doing the pieces. What happens if one of the helpers sends back nothing, or garbage?**

You're describing the orchestrator-workers pattern: the planning LLM is the orchestrator and the helpers are workers. Workers may indeed return empty or malformed responses, so plan for that failure mode.

The Python implementation in the Claude Cookbook recipe "Orchestrator workers" (December 19, 2024) deals with it through validation that catches and handles worker failures, and it counts this error resilience among the pattern's benefits. Validation is different from trying again, though. Retry logic for failed workers appears in the recipe as a suggested enhancement, so add it yourself if you want a failed subtask to be rerun.